**Q: We're moving off the deprecated Zoom Revenue Accelerator endpoints. Will the current versions want different scopes, or can we keep what we have?**

Usually the scopes match, with one exception. The granular scopes reference in the Zoom plugin, a partner-built Claude plugin in Anthropic's knowledge-work-plugins repository, lists most Revenue Accelerator Accounts and Conversations endpoints twice, once marked [Deprecated] and once current, and the paired rows generally show identical OAuth scopes. The exception is "Add new comments to the conversation". Its deprecated version is listed with `zra:write:conversation_comment`, while the current version is listed with `zra:read:list_conversation_comments`; each also has an `:admin` form. The latter is the same scope that the reference gives for "Get conversation comments".